**Three teams, three different answers about the same competitor**

At a construction software company, director Marcus notices that product marketing, sales enablement and the reps in the field each describe the main rival differently. One uses an old spreadsheet, another a personal slide, and a third improvises.

Sharing a custom Claude skill addresses this. A product marketer on his team built a competitive comparison in Claude Cowork, told Claude the team's rules and saved the task as a skill named `/competitor-comparison`. That skill now carries the company's positioning, its deck template and its matrix columns, meaning the columns of the Excel feature-by-feature comparison.

Marcus asks her to share the skill with her teammates. With PMM (product marketing), sales enablement and the field all using `/competitor-comparison`, the same competitor question gets answered the same way, whichever team receives it.